On a Windows machine without Git Bash installed, Claude Code ran shell commands through PowerShell starting with release 2.1.120 (April 28, 2026), which dropped Git for Windows as a prerequisite. That fallback applied when Git for Windows was missing. The PowerShell tool had already gained parity with Bash on approvals: since 2.1.119 (April 23, 2026), its commands could be auto-approved in permission mode.